**`azure-key-vault-role.json`, Entra ID and `validate-store`**

`iam/azure-key-vault-role.json` defines the custom role that a self-hosted Claude Managed Agents server needs for Azure Key Vault. Replace `SUBSCRIPTION_ID` in the file, create the custom role from it, and assign the role on the key vault to the identity that the server runs as. The server authenticates with Microsoft Entra ID, which is also how it authenticates for Microsoft Foundry. Before you rely on the key vault, run `cma-server validate-store` against it; the command creates, reads and deletes a test secret.